**Leave `resumption` off a fallback credit retry**

A retry that carries a fallback credit token should match its origin in one respect: no `resumption`. The token was produced by a request without Resumable Messages, Claude Platform's beta for resuming turns, so its retry omits the feature too. A request that has the fallback credit token and no resumption token can otherwise fail with a 400 `invalid_request_error`, and `error.details.error_code` then reads `resumption_token_required`.